**Our Claude moderation filter has run for months and I can't tell whether it's too strict or too lax. How do I find out, and what do I adjust?**

Assess it regularly with metrics such as precision and recall. Precision is the share of flagged items that truly break your rules, so a low figure points to over-blocking. Recall is the share of rule-breaking items that were caught, so a low figure points to misses. These measures fit because content moderation is a classification problem.

Anthropic's recommendation for a deployed Claude moderation system is to feed that data into iterative refinement of three things: the moderation prompts, the keywords and the assessment criteria. Make a change, measure again, and repeat on a regular schedule.